`waived` is one of four conflicts statuses in the `/matter-intake` skill, which belongs to the litigation-legal plugin in Anthropic's claude-for-legal repository. The skill describes it as rare and requires a conflict-waiver rationale before accepting it. Writing the waiver itself falls outside the skill. What the intake captures is limited to three things: that a waiver exists, who signed it and where it lives.